**Did Impel's AI roleplay training move any real numbers, and do reps use it when nobody makes them?**

Anthropic's case study reports gains on both counts. With its Claude-built roleplay agent, Impel, which makes AI for automotive dealers, cut ramp time, the period reps need to get comfortable with a new product, from 3 to 6 months to an average of 1 month of structured roleplay and certification. SVP of Operations Britt DeJohn reported up to 20% fewer escalations in the first two months of a new product or feature rollout.

On voluntary use, roughly 25% of Impel's go-to-market staff practiced in the month before the case study, beyond any certification requirement. "That wasn't mandated," DeJohn said.